Three keyword arguments describe a minimal Claude API request in Python: the model (`"claude-opus-5-6"`), `max_tokens` (`1000` in the quickstart) and `messages`, a list of dictionaries with `role` and `content` keys. They go to the `create` method on `client.messages`, where `client` is an Anthropic Python SDK client constructed without arguments.

```python
import anthropic

client = anthropic.Anthropic()
message = client.messages.create(
    model="claude-opus-5-6",
    max_tokens=1000,
    messages=[{"role": "user", "content": "Suggest a name for a hiking club."}],
)
```

In the Claude API quickstart, code of this shape is saved under the name `quickstart.py`, and the command `python quickstart.py` executes it.